**If I mistype the tunnel domain, the MCP tunnel setup step will just reject it, right?**

No, the setup component of the Claude Enterprise MCP tunnel stack has no way to detect a wrong domain, so a person has to check it. Ask an Owner (someone with the Owner or Primary Owner role) to open the tunnel's page in claude.ai and compare its ID and domain with the values in your deployment.

Where those values live depends on how you deploy. With Docker Compose they are `TUNNEL_ID` and `TUNNEL_DOMAIN` in `.env`. With Helm they are in `values.yaml`. For reference, an ID starts with `tnl_`, and a domain looks like `abc123.tunnel.anthropic.com`.